Writing a startup script for a lab workstation, a research technician wants the sound service running before a Zoom-based recording tool launches. Sometimes it is already up from an earlier session and sometimes it is not, and he wants one line that handles both cases.

The Zoom plugin's Linux PulseAudio guide, part of the video-sdk skill in anthropics/knowledge-work-plugins, covers this in its configuration steps for the Zoom Video SDK for Linux. It starts PulseAudio only if it is not already running:

```bash
pulseaudio --check || pulseaudio --start
```

The `pulseaudio --check` part tests whether PulseAudio is running, and the `||` means `pulseaudio --start` executes only when that check fails. PulseAudio matters here because, per the guide, the SDK's raw audio callbacks will not work without it.